A Claude Tag admin, an Enterprise-plan member whose custom role includes the **Claude Tag Admin** permission, can operate two kinds of on/off switches for Claude in Slack. The **Enable Claude Tag** switch on a workspace or a channel turns Claude on or off there. The **Respond in all channels** switch on the **Slack** page does so for every channel. A third, similarly named switch, **Enable Claude Tag in Slack**, is outside the permission and is Owner-only.